**The `signature` field in Claude extended thinking on Amazon Bedrock**

The `signature` field is a cryptographic signature attached to Claude's reasoning content when extended thinking is used on Amazon Bedrock. It sits inside `reasoningText`, next to the `text` field that holds the thinking. Its job is to ensure that the thinking text cannot be modified. When an application includes Claude's previous reasoning in a follow-up conversation, the signature verifies that the content has not been tampered with. This check prevents potential safety issues that could come from altered reasoning text.